# Design note: tokens and the API endpoint in self-hosted Claude Code sessions

A wrapper script on a Claude Code self-hosted runner (public beta, Team and Enterprise plans) receives two token variables and one API base URL that shape its design.

`CLAUDE_CODE_SESSION_ACCESS_TOKEN` carries identity. It is the session JWT with the prefix `sk-ant-cc-`, and its `act` claim names the session creator, adding the email if the creating surface recorded it. The value in the wrapper's environment is fixed at spawn time, since refreshes arrive on the child's stdin.

`CLAUDE_CODE_OAUTH_TOKEN` is what the child, the Claude Code process, uses for model inference. It is an OAuth access token that lives about 30 minutes. Before it expires, the runner mints a replacement and delivers it over the child's stdin, so a wrapper has to keep stdin attached or the initial value is all it sees. A leaked copy stays usable for roughly 30 minutes as a bearer credential, and the organization's IP allowlist should not be counted on to bound its use. The token must not be logged, written to disk, or forwarded outside the session container.

A self-hosted Agent Proxy changes both variables: each then holds a token that works only through the proxy, unless the runner registers directly.

`ANTHROPIC_BASE_URL` is the API base URL that the child will call. The control plane delivers it per session, normally as `https://api.anthropic.com`. The wrapper should leave it alone, because the inference credential is an Anthropic-issued OAuth token and other providers don't accept it.